**Our database stores a `uprof_` ID per customer, with months of usage behind each. Will linking reset or renumber them?**

It won't. A user profile is a record in your own Claude organization that stands for one of your customers, and Linked billing (beta on the Claude API) can link one that already exists. The ID stays the same after linking, and so does the usage history, so your stored IDs remain valid. Archived profiles are the exception: they can't be linked.

For a customer without a profile, create one once and save its ID. In Python:

```python
client = anthropic.Anthropic()

profile = client.user_profiles.create(
    name="Example Customer Inc.",
    external_user_details={"reference_id": "cust_2abc3def"},
)

print(profile.id)
```

If Anthropic has limited your organization to billing customers, also send `"access_type": "passthrough"`.